The `CLAUDE.md` contributor guide in Anthropic's `anthropic-sdk-rust` repository lists rules that every client library shares, and several of them cover error types. A failure that a caller may want to handle separately gets a type or value the caller can match on, and that type follows the SDK's existing error design. Contributors reuse the error types already there before adding one, although a family of related failures can have a type of its own. The original error is kept as the cause.